"When you pick a bookkeeping tool, connect it and this gets deeper" mentions a kind of tool and no brand. That sample sentence shows how Anthropic's small-business plugin is to speak to an owner who has nothing in a given category: it names the category and leaves products out. The work still goes ahead through the recipe's zero-connector path, which needs no connected tool. Both requirements come from the plugin's connector neutrality rule in `shared/connector-neutrality.md`.